**Planning a change window for two clusters under Argo CD**

A team runs its Claude Enterprise MCP tunnel stack on two clusters managed by Argo CD and wants to expose one more MCP server. Its plan starts by switching automated sync off for the work. On the first cluster, it verifies the server certificate on the proxy, maps the new name to the server, reviews the proxy settings, and applies the result to the running stack. It then repeats all four on the second cluster, because the add-a-route steps apply everywhere the stack runs.